**Reference card: where harness text goes in a Claude conversation**

Harness text is text that application code, and not the user, adds to a Claude API conversation. Two kinds help with latency. The *clock* reports elapsed time against any limit. The *last-call message* is sent on the turn before a cap on calls and tells the model that its next call is its last.

| Text | New-message form | In-message form |
|---|---|---|
| Clock | Preferred, after the newest user message | End of the newest user message |
| Last-call message | Available | End of each of that turn's tool results |

**Rule for repeated clocks.** Readings accumulate and are never replaced. A three-turn conversation against a 120-second limit carries all three:

```text
user message 1    clock: 0s of 120s     (left as sent)
user message 2    clock: 35s of 120s    (left as sent)
user message 3    clock: 80s of 120s    (new)
```

Going back to update or tidy the first two would rewrite earlier content, and the cached prefix (the unchanged start of the prompt that prompt caching reuses) would stop matching.

**What to expect from the clock.** Showing elapsed time, together with telling the model that time matters, targets ordinary tasks and not only the slowest ones. Anthropic documents a measured effect, but those figures hold for the placement it tested. An application that places the text differently has to measure its own result and check quality on its eval.

**Check first.** Some models read harness text inside or straight after a tool result as a possible prompt injection. Consult the target model's migration guidance before adding any text of this kind.